Between jobs in late January, a plumber types `/tax-prep` on its own and hopes he won't face a long questionnaire. The `tax-prep` skill in Anthropic's small-business plugin is written to avoid one. In Step 0, when the `--mode` argument (`quarterly`, `1099`, or `both`) was not given, Claude is told to state the mode it inferred from the date in one line and let the owner redirect.

The skill's sample wording fits his timing: "It's late January, so I'll prepare both the Q4 estimate and your 1099 list. Want something different?" October through January defaults to `both`, which explains that choice. The skill tells Claude not to run a discovery interview, because the owner already typed `/tax-prep`. The plumber can accept the inferred mode or ask for a different one.